**Questions from a team that already collects every Compliance API activity**

*Do we need a separate request to get Security posture activities?*

No. These activities, which report changes to people's attestations (recorded statements) about security controls, are part of the Activity Feed at `GET /v1/compliance/activities`. For an organization that has them, a full-feed integration gets them along with everything else, unless it sends an `activity_types[]` filter that omits `org_security_control_attestation_updated`.

*Then is there anything to review?*

Two behaviors deserve a look. One is what your handler does with values it does not recognize. The other is whether your integration picks up activities that become queryable late, after the feed's usual 1-minute indexing lag and with a `created_at` already in the past.

*What counts as an unrecognized value?*

Either the `type` of an activity or the value of one of its fields. Here are some fields of a Security posture activity:

```json
{
  "id": "activity_01Hq7ZtYc4Vb2NmKx8RsPd3W",
  "type": "org_security_control_attestation_updated",
  "control": "directory_sync_enabled",
  "action": "attested",
  "status": "accepted_risk"
}
```

A handler written before it met this `type` may not know it. A handler that knows the type may still meet a `control`, `action` or `status` value that is new to it.

*How should the handler treat those cases?*

It should pass the activity through. An unknown `type` or field value is no reason to reject or drop it.

*And the late activities?*

Re-read a 4-hour look-back window on every run and a 15-day window once a day, dropping any activity whose `id` you have already stored.